The office manager at a small lettings agency in Bilbao keeps an inventory of everything staff add to Claude. A colleague wants to add an insurance helper for landlords, and she needs the exact list of actions it makes available.

The helper is the ARAG Spain Insurance Products connector, and its Claude marketplace listing shows four tools, the named functions that a connector provides:

```
calculate_rental_price
get_arag_contact_details
get_rental_product_information
record_ui_action
```

She can record these four names beside the connector's described scope. At launch it supports ARAG Home Rental, and it can explain the protection, request an indicative annual price and provide approved ARAG Direct Sales contact details. It does not issue policies, collect payments or manage claims. Her inventory entry lists `calculate_rental_price`, `get_arag_contact_details`, `get_rental_product_information` and `record_ui_action`.